# Checklist: trying Claude Python samples with an organization-scoped key

Use this list when your Developer API key for the Claude API is scoped to the organization, meaning it works in several workspaces and each request has to say which one.

- [ ] **`ANTHROPIC_API_KEY` holds the key.** SDK samples, CLI samples, and cURL samples that send `x-api-key` in the Claude Platform documentation all read this variable. The key's scope adds one more requirement: every Claude API sample must name a workspace.
- [ ] **The sample sends `anthropic-workspace-id`.** When running many Python SDK samples in a row, set it once on the client with `default_headers`:

```python
workspace_client = Anthropic(
    default_headers={"anthropic-workspace-id": "wrkspc_01AbCdEfGhJkLmNpQrStUvWx"},
)
```

For a single call, `extra_headers` does the job:

```python
client = Anthropic()
message = client.messages.create(
    model="claude-opus-5-6",
    max_tokens=1024,
    messages=[{"role": "user", "content": "Hello, Claude"}],
    extra_headers={"anthropic-workspace-id": "wrkspc_01AbCdEfGhJkLmNpQrStUvWx"},
)
print(message.content)
```

- [ ] **You can tell the two header-related 400s apart.** Both have the type `invalid_request_error`, so the message is what distinguishes them.
  - A message beginning `This API key is not scoped to a workspace` means the header was left out. Add it, or switch to a key that is scoped to a workspace.
  - The message `anthropic-workspace-id header must be a valid workspace ID.` means the header arrived with a value that isn't a valid ID. Replace the value with the workspace's `wrkspc_` ID.